A developer at a brokerage finds that her first autonomous AI project can't reach two systems it needs: one is recent, and the other dates back decades. She has to decide how to connect them and which to tackle first.

Anthropic's article "Building AI agents for financial services" says the first question is whether the AI agent has direct integration with the necessary systems. If it doesn't, teams have two practical options: build custom connectors, typically through APIs or MCP, or implement middleware, software that bridges the communication gap. For early agentic solutions, the article recommends integrating with modern platforms that have APIs and standard protocols, which points her to the recent system first. Connecting the legacy one requires middleware that translates between systems while maintaining transaction integrity and audit trails.